A data engineer likes a tidy session list in the Code tab of Claude Desktop. She used to delete old sessions freely, knowing she could pull one back up from the terminal if she needed it. This week she tried that, and the session wasn't there.

Claude Desktop v2.9939.2 (2026-09-24) changed what deleting a Code tab session does. Deletion now also removes the session's Claude Code transcript and related files from the computer. As a result, this Claude Code command can no longer reopen a deleted session:

```
claude --resume
```

On v2.9939.2 or later, she deletes only the sessions that she is finished with, and she copies out anything worth keeping before she does.